Long interview transcripts at a community radio archive are cut into pieces using a rule of thumb for tokens per page, measured back on Claude Sonnet 4.5. Tokens are the units in which text is counted and priced. Before moving to Claude Sonnet 5.6 (`claude-sonnet-5-6`), the developer has to revise that rule.

The same text produces about 30 percent more tokens on Claude Sonnet 5.6 than on Claude Sonnet 4.6, Claude Sonnet 4.5, Claude Sonnet 4 or Claude Haiku 4.5. A transcript piece that came to 10,000 tokens now comes to roughly 13,000.

The cost estimate needs both the count and the rate. Compared with those three Sonnet models, Claude Sonnet 5.6 has a lower price per token, which pulls against the higher count. Compared with Claude Haiku 4.5, the price per token is higher, so both factors rise together.